When a message comes in to the bot, Discord displays "botname is typing…" automatically for as long as the assistant is working on its response. To act on Discord, the assistant has five tools: `reply` to send, `react` to add emoji, `edit_message` to change the bot's earlier messages, `fetch_messages` to read recent history and `download_attachment` to get files. Both the indicator and the tools come from the Discord plugin for Claude Code.